Before approving a new tool for her editors, a content operations lead named Hana wants to know whether it handles the whole job or stops at drafting. Her team works in Agility CMS and takes items from model design to approval.

The Claude marketplace listing for the Agility CMS MCP server, which connects AI assistants to Agility, says that 27 tools cover the full authoring and publishing workflow. According to the listing, they can:

- discover instances, locales, containers and sitemaps;
- inspect or change content models, component models and page templates;
- retrieve, create, update, publish or delete content items across multiple locales;
- compose pages from zones and modules;
- upload, browse and remove media;
- move items and pages through approval.

Hana can compare her team's steps against those six areas to see where an assistant could take part.